A teaching assistant named Tobias runs a Python script in which Claude reviews student repositories. He wants a line printed whenever Claude uses a tool, without influencing what happens next.

A hook in the Python Agent SDK does this: it is a callback that runs on an event such as a tool call. Tobias can write it as an async function that takes three arguments, `input_data`, `tool_use_id` and `context`, and returns a dict:

```python
from typing import Any
from claude_agent_sdk import HookContext


async def log_tool_use(
    input_data: dict[str, Any], tool_use_id: str | None, context: HookContext
) -> dict[str, Any]:
    print(f"Tool used: {input_data.get('tool_name')}")
    return {}
```

For a tool hook, `input_data["tool_name"]` names the tool and `input_data["tool_input"]` holds its input. Since a logging hook has no decision to make, it returns the empty dict `{}`. The function is then registered through the `hooks` option of `ClaudeAgentOptions`.